**Moving from a Messages API loop to Claude Managed Agents: where do my system prompt and model choice go, and how do I feed the agent background material?**

Both stay under your control. The system prompt and the model are the same fields you used with the Messages API, but in Claude Managed Agents (beta) they belong on the agent definition, which the Python SDK creates with `client.beta.agents.create()`. A value such as `model="claude-opus-5-6"` moves from your `client.messages.create()` call to that definition.

For background material, there are three ways to inject context: write it into the system prompt, provide it as file resources, or supply it through skills.